Progressive disclosure, in the component schemas of Anthropic's create-cowork-plugin skill (anthropics/knowledge-work-plugins), describes the three levels at which a plugin skill's content enters context. Level 1 is metadata, meaning the name plus description at about 100 words, and it is always in context. Level 2 is the `SKILL.md` body, core knowledge of under 5k words, which loads when the skill triggers. Level 3 is bundled resources (references, examples and scripts), which are unlimited in size and load as needed.